Several people on Nadia's enablement team publish plugin updates, and she has been keeping a spreadsheet in which each person types their name after an upload. Entries get forgotten.

The Plugins API, available to Claude Enterprise organizations only, reports the uploader itself. The PluginVersion object returned by Create Plugin Version has a `created_by` object that identifies who uploaded that version. An example response shows:

```json
"created_by": {
  "email_address": "user@example.com",
  "type": "user_actor",
  "user_id": "user_01WxYzAbCdEfGhJkMnPqRsTu"
}
```

In this example `type` is `"user_actor"`, and the object gives an `email_address` and a `user_id` prefixed `user_`. Nadia's upload script can save `created_by` beside the version's `id`. The field is null when the uploader was not recorded, so the script needs a fallback for that case.